**What an admin's Always allow setting permits**

Always allow, when an admin applies it to a write tool in Claude's Microsoft 365 connector, reaches beyond ordinary chat. In "Automatically approve" mode, Claude may use that tool without asking anyone first. The same is true in some scheduled tasks, for example a cloud scheduled task set to "Automatically approve" or a Claude Code routine. A write tool is one that takes an action, such as sending an email or a Teams message.